At startup, Amara's bookkeeping agent asks for stricter review of its payments MCP server, but that server connects later in the session. The call comes back with a warning, and she has started writing retry logic that waits for the connection.

The retry is unnecessary. In the TypeScript Agent SDK, the `Query` method `setMcpPermissionModeOverride(serverName, mode)` resolves with `{ warning }` when no server by that name is known yet. Claude Code stores the override anyway and applies it once a server with that exact name connects.

```typescript
const result = await q.setMcpPermissionModeOverride("payments", "default");
console.log(result);
```

The warning is a typo check, not a failure, so Amara should compare the name she passed with the server's real name. The method requires TypeScript SDK v0.3.187 or later and streaming input mode, and the override acts only in `bypassPermissions` or `auto` sessions.